**Slack identity matching for Claude Tag session links**

Identity matching is how claude.ai links you to your Slack user when you open a Claude Tag session link. It looks for a connected Slack account first and, failing that, uses the email address on your Claude account. If the link shows a not-found page, sign in with the account that belongs to the organization paired with your Slack workspace. When your Claude email and Slack email differ, connect your Slack account first: DM `@Claude`, and it prompts you.